**My TypeScript Agent SDK app passes `disableAllHooks` in `managedSettings` and nothing changes. What should I check?**

Check two things. The first is the version. Passing `disableAllHooks`, `allowedHttpHookUrls`, `httpHookAllowedEnvVars`, or `disableSkillShellExecution` through the Agent SDK's `managedSettings` option requires Claude Code v2.1.309 or later, or TypeScript Agent SDK v0.3.309 or later.

The second is the machine your app runs on. Despite the option's name, whatever your application puts in `managedSettings` counts as parent settings, meaning settings supplied by the host process that launches Claude Code. If an administrator deploys managed settings on that machine, Claude Code can ignore parent settings unless the administrator lets an embedding host add policy. On such a machine, ask the administrator whether that has been allowed.